**Q: When a Claude Code agent gets its own worktree, we need to run our version-control setup first and clean up afterwards. Is there an event to attach to?**

There are two. Claude Code 2.1.50 (February 20, 2026) added these hook events:

- `WorktreeCreate`, for when agent worktree isolation creates a worktree.
- `WorktreeRemove`, for when it removes one.

Their purpose was to enable custom VCS (version control system) setup and teardown. Put your setup on `WorktreeCreate` and your cleanup on `WorktreeRemove`. The events are tied to agent worktree isolation, the feature that lets an agent run in an isolated worktree. The same release let agent definitions request that isolation with `isolation: worktree`.